**Q: Pods from the old beta MCP tunnel are gone. What finishes the removal?**

That depends on the tool that deployed the Claude Enterprise tunnel's old install.

- **Helm:** uninstall the release, chained to the pod wait with `&&`.
- **Argo CD:** delete the install's Application.
- **`kubectl apply`:** delete the resources in the install's manifests from the cluster.

The Helm form, with the default name `mcp-tunnel`, is:

```bash
kubectl -n mcp-tunnel wait --for=delete pod --timeout=330s \
  -l app.kubernetes.io/instance=mcp-tunnel,app.kubernetes.io/component=gateway &&
  helm uninstall mcp-tunnel -n mcp-tunnel
```

Argo CD and `kubectl apply` installs leave out `helm uninstall` and the `&&` before it. Don't name `mcp-tunnel-3` in any of this, because that would act on the new install.